**Q: Clicked Add for our encryption key on Claude Enterprise and it failed the check. First thing to look at?**

Look for your Anthropic organization ID on the key. A customer-managed encryption key (CMEK) has to carry that ID, which ties the key to your organization, and a key without it fails Anthropic's check. On Claude Enterprise the check runs when you click **Add**, and on Claude Platform the button is **Verify**.

Depending on your key management service (KMS), the ID belongs in a key policy condition, a label, or a tag, and the setup instructions for your KMS show which. One product differs: on Claude Platform on AWS, the key policy names your AWS account instead of your organization ID.